Short-lived background functions power a car dealership's reporting system, and none of them stays up long enough to follow a live feed while Claude builds the monthly inventory aging report. The developer needs a way to check in now and then and see how the report was judged.

Claude Managed Agents (beta) offers two ways to learn the status of an outcome, a goal that a grader scores against a rubric. One is watching the event stream for `span.outcome_evaluation_end`. The other is polling: retrieve the session and read its `outcome_evaluations` list. Each entry has an `outcome_id`, such as `outc_01a...`, and a `result`, such as `satisfied`.

Polling suits these functions, which only need the session ID. The terminal results are `satisfied`, `max_iterations_reached`, `failed` and `interrupted`, while `needs_revision` means the agent is starting another iteration and a later check is needed.